**Tunnel `transport` and relay `token` in the MCP tunnels beta (Ruby SDK)**

`transport` is a read-only object on Tunnel in the MCP tunnels beta, where MCP stands for the Model Context Protocol. Version 1.75.0 of the Anthropic Ruby SDK added it on 2026-09-30. That release also changed the response to creating a tunnel, which began returning the one-time relay `token`. Both changes belong to a beta feature.